The date 4/1/26 matters to a HIPAA-ready organization on the Anthropic API, because versions of Anthropic's Business Associate Agreement (BAA) accepted after it cover a set of API features as Eligible Services. Some API features remain excluded from the BAA. Among the covered ones are Computer Use and four APIs: the Compliance API, the Org Management API, the Models API and the Token Counting API.